**Both ZDR and HIPAA show as "Not eligible" for Claude Managed Agents. Can I treat the two as one identical rule?**

Keep them separate, because the labels match but the exceptions don't.

- **Zero data retention (ZDR):** Managed Agents is not eligible, except for self-hosted Managed Agents under Legacy ZDR.
- **HIPAA:** Managed Agents is not eligible, and this applies to all Managed Agents sub-features.

A self-hosted deployment under Legacy ZDR shows the difference: it falls within the ZDR exception, yet it remains ineligible for HIPAA. Merging the rules would either erase the ZDR exception or wrongly extend it to HIPAA. Both statuses cover the same endpoints of the beta Managed Agents API: `/v1/agents`, `/v1/sessions` and `/v1/environments`.